**Published a minute ago, and nobody can find it**

Sofia runs customer support at a company where nobody has to approve what members add to the common collection in Claude. She clicks "Publish to org" on her ticket-triage plugin, tells her team, and hears back that it isn't listed.

A Claude plugin is a package of skills, connectors and sub-agents, and Team and Enterprise members can publish the ones they uploaded or created to the organization's library. If the organization doesn't require review, the plugin is published to the library and available to everyone in the organization to install.

One condition can delay the listing. If the organization has security scanning turned on, the plugin isn't listed for others until it passes the scan, which usually takes a few minutes. Sofia's company has scanning on, so her team should look again shortly.